# Reading a C# listing from top to bottom: meeting notes to an action item

Claude structured outputs constrain a response to a JSON schema that travels with the request. The listing below hands the Claude C# SDK that schema as raw JSON values.

```csharp
using System.Text.Json;
using Anthropic;
using Anthropic.Models.Messages;

var client = new AnthropicClient();

var response = await client.Messages.Create(new MessageCreateParams
{
    Model = Model.ClaudeOpus5_6,
    MaxTokens = 1024,
    Messages = [
        new UserMessageParam { Content = "Find the action item: Priya will send the slides, and it's urgent." }
    ],
    OutputConfig = new OutputConfig
    {
        Format = new JsonOutputFormat
        {
            Schema = new Dictionary<string, JsonElement>
            {
                ["type"] = JsonSerializer.SerializeToElement("object"),
                ["properties"] = JsonSerializer.SerializeToElement(new
                {
                    owner = new { type = "string" },
                    urgent = new { type = "boolean" },
                }),
                ["required"] = JsonSerializer.SerializeToElement(new[] { "owner", "urgent" }),
                ["additionalProperties"] = JsonSerializer.SerializeToElement(false),
            },
        },
    },
});

if (response.Content.Select(block => block.Value).OfType<TextBlock>().FirstOrDefault() is { } textBlock)
{
    var item = JsonSerializer.Deserialize<JsonElement>(textBlock.Text);
    Console.WriteLine(item);
}
```

**The three `using` lines.** They bring in `System.Text.Json`, `Anthropic` and `Anthropic.Models.Messages`.

**The call.** `client.Messages.Create` is the ordinary Messages create method, awaited on a `new AnthropicClient()`. The structured part is the nesting of `OutputConfig`, then `JsonOutputFormat`, then `Schema`.

**The dictionary.** Each key is a JSON Schema keyword, and each value is a `JsonElement`. An anonymous object is a compact way to write `"properties"`, and a string array serves for `"required"`. Both pass through `JsonSerializer.SerializeToElement`. Every object in the schema needs `additionalProperties` set to `false`.

**The `if`.** It unwraps each content block's `Value`, keeps the `TextBlock` items and takes the first. The pattern `is { } textBlock` fails when there is none, so deserialization runs only when a text block exists.

**The decode.** The program itself parses the JSON text. Raw-schema code in Go does that step with `json.Unmarshal`, and Java code uses Jackson's `ObjectMapper.readTree`. In TypeScript, `client.messages.parse()` delivers the object already parsed in `response.parsed_output`.